For dividing safely in Snowflake SQL, the sample ShopCo skill in Anthropic's `data` plugin offers a choice between a result of zero and a result of NULL. According to its notes, the function that gives back 0 is `DIV0(a, b)`, while the one that gives back NULL is `DIV0NULL(a, b)`. Both appear under the "Safe division" bullet in the SQL Dialect part of the example skill produced by `data-context-extractor` for that fictional company.